**Q: What file do I get from a `modernize-assess --portfolio` run, and what's in it?**

Portfolio mode of `modernize-assess`, part of Anthropic's code-modernization plugin for Claude Code, writes `analysis/portfolio.html`. It has one row per system and ten columns: System, Lang, KSLOC (thousands of source lines of code), Files, Complexity per KSLOC, Most complex file, Dep Freshness, Doc Coverage %, Complexity index and Risk. The index and Risk cells are graded from green to red. The page also carries a recommendation of 2–3 sentences saying which system goes first and why. Once the file is written, Claude tells you to open it and then stops.